**Provenance and name: two tests in the sec-default mod**

Claude Code's sec-default mod decides whether something belongs to an organization in two ways. It uses the result either to skip the `user` tier, where a person's plugins run, or to refuse a caller from that tier.

**By provenance.** At `tool.describe`, `command.describe`, `agent.offer`, `agent.spawn` and `agent.report`, the mod looks at the pinned `e.provider.tier`. Policy-installed plugins, the managed folder and policy MCP servers show as `prepend` or `append`, and their events skip a person's plugins. Subjects from `user`, `builtin` or `core` pass normally. One result is that an organization's agent's report is neither rewritten nor consumed by a person's plugin.

**By provenance and name.** `tool.offer` uses the provider test and also recognizes tools by name. The user tier is skipped for:

- a tool of a server that policy names or delivers, including one on `allowedMcpServers` that a person configured
- a tool of a plugin that policy seats or turns on, including one the engine leaves in the `user` tier
- every `mcp__` tool where the server file cannot be read

Any other tool passes. A person's plugin therefore cannot keep from a model a tool that it could not remove from the tool pool, though it can still withhold a built-in tool inside an organization's agent.

**By caller and name.** At `tool.register`, callers in `prepend` or `append` skip the user tier. A `user`-tier caller is refused if its `mcp__<plugin>__<tool>` name would read as a tool of a server the organization delivers, or its name reads as a plugin the organization seats, apart from an exemption for ids that managed `enabledPlugins` turn on. The engine pins the name at this event, and `tool.list` judges earlier registrations again.